`anthropic-beta`, `thinking.block_binding` and `role: "system"` messages are the three request elements that a library, proxy or gateway should leave alone when relaying Claude API traffic for models with preserved thinking. The header and the setting pass through exactly as the caller sent them. A system message, used for mid-conversation operator instructions on models that accept it, stays at its position in `messages`:

```json
{
  "role": "system",
  "content": "Plan mode is off. You can edit files."
}
```

Moving it into top-level `system` invalidates existing thinking.